Two shared files govern what Claude for Manufacturing command-center pages reveal and how they look. `secret-config.md` covers the audience rule for sensitive values: a Sales page shown to a customer carries no margin line, while the internal one may. `artifact-style.md` sets the house style that pages render in, with one exception, a controlled document, which keeps the plant's own template.